Technology competence, in Anthropic's guidance on using Claude for legal work, is now part of a lawyer's duty of competence. From that starting point Anthropic argues that rules which scare lawyers away from capable tools do not protect clients. Such rules, it says, make representation slower and more expensive, in a system where most people already can't afford a lawyer. This position is Anthropic's own perspective as of June 2026 and is not offered as legal advice.